**Q: We're on Enterprise and I can't find Claude Sheets. My friend at a company on Team has it. Is it Team-only? Does it have a separate quota?**

It isn't limited to Team. Claude Sheets, the spreadsheet built into Claude, is available in beta on Pro, Max, Ultra, Team, and Enterprise plans. The difference you're seeing comes from the defaults: Team plans have it on by default, while Enterprise plans have it off until an Owner or Primary Owner turns it on in Organization settings > Artifacts.

On usage, the work Claude does in Claude Sheets counts toward your plan's usage limits, the same way the rest of your work with Claude does.